**Q: My Zoom Video SDK console app on Windows starts the join and then none of my event handlers ever run. What could be missing?**

Check for a Windows message loop. The Zoom plugin's Windows Video SDK session join example, in the anthropics/knowledge-work-plugins repository, calls the loop mandatory and warns that the SDK's callbacks never fire without it. The example's loop keeps running until the global flag `g_exit` becomes true. On each pass it removes every pending message with `PeekMessage`, hands each one to `TranslateMessage` and `DispatchMessage`, and then pauses with `Sleep(10)`:

```cpp
while (!g_exit) {
    MSG msg;
    while (PeekMessage(&msg, NULL, 0, 0, PM_REMOVE)) {
        TranslateMessage(&msg);
        DispatchMessage(&msg);
    }
    Sleep(10);
}
```